A developer who kept thinking switched off on Claude Sonnet 5.5 will find no equivalent setting on Claude Sonnet 5.6. The newer model can't have thinking disabled, so such code should be moved to `low` effort with thinking active. Nothing special has to be sent to activate it: omitting the `thinking` field (`Thinking` in Go and C#) is enough. Those who prefer to be explicit can send `thinking: {"type": "adaptive"}`. Either way, the request runs in the mode called adaptive thinking.